A procurement analyst is evaluating a five-person analytics company whose homemade NDA has several problems. Marking up each one could take days of back and forth, and he wants the trial to start soon.

The counterparty guidance in the nda-review skill, which belongs to the commercial-legal plugin of Anthropic's claude-for-legal repository, points to a shorter route. According to the skill, startups will usually take "our paper," meaning the company's own NDA form. So when a startup's NDA has issues, the fastest path is often "let's use ours" rather than redlining theirs, that is, marking it up with proposed edits. The skill does not draft the replacement. If the answer is to use the company's form, the analyst pulls it from the team's CLM (contract management) or document system.